# Decision guide: API call or Console session for disabling a federation rule?

An organization administrator wants a workload identity federation rule to be disabled for one workspace. The Claude API offers the beta Remove Federation Rule Workspace endpoint for that job, at `DELETE /v1/organizations/federation_rules/{federation_rule_id}/workspaces/{workspace_id}`. Three questions settle whether and how to use it.

**What is the rule's `oauth_scope`?**

| Rule's `oauth_scope` | Route |
|---|---|
| `workspace:developer` | The API call with an OAuth token |
| `workspace:inference` | The API call with an OAuth token |
| Any other scope | A Console session may be needed |

Two different scopes are involved, and they are easy to confuse. The values in the table describe the rule being managed. The token that makes the call has its own required scope, `org:admin`.

**Which credential is available?** An OAuth access token with `org:admin` is the credential the endpoint requires. An administrator can get one with `ant auth login --scope org:admin`, and a workload identity federation rule is the other way to obtain it. Someone who holds only an Admin API key needs to get the OAuth token first, since Admin API keys are not accepted.

**Will the call run more than once?** A cleanup script that may be rerun can send the DELETE each time without first checking whether the rule is still enabled for the workspace. The endpoint is idempotent and succeeds even if the enablement was removed earlier. A successful call returns HTTP 200 with `type` set to `"federation_rule_workspace_deleted"`.